The console of a pet-adoption site's C# tool shows forty cheerful animal bios and two error words, with nothing to say which animal any line describes. Its author assumed the lines would print in the same order as the prompts he submitted.

With Message Batches, the Anthropic C# SDK returns output through `ResultsStreaming`, and results can come in any order. The fix is to start every printed line with `item.CustomID`, the identifier set on each request at submission, such as `"req-1"`. Both successes and errors get the prefix:

```csharp
await foreach (var item in client.Messages.Batches.ResultsStreaming(batch.ID))
{
    if (item.Result.TryPickSucceeded(out var ok))
    {
        foreach (var text in ok.Message.Content.Select(b => b.Value).OfType<TextBlock>())
        {
            Console.WriteLine($"{item.CustomID}: {text.Text}");
        }
    }
    else if (item.Result.TryPickErrored(out var failed))
    {
        Console.WriteLine($"{item.CustomID}: {failed.Error.Error.Type.Raw()}");
    }
}
```

Each bio and each error type now traces back to the request that produced it.